**Three kinds of JSON a tutorial calendar agent sends to Claude**

In Anthropic's tool-using agent tutorial, the Python agent with two calendar tools can send Claude three shapes of tool output. A booking through `create_calendar_event` produces `{"event_id": "evt_123", "status": "created", "title": tool_input["title"]}`. A lookup through `list_calendar_events` produces `{"events": [...]}`. A name matching neither produces `{"error": f"Unknown tool: {name}"}`. Whichever dict results is serialized with `json.dumps(result)` before going to the Claude API. All three come from a single function that branches on the tool name, `run_tool(name, tool_input)`.